**When Claude Code restricts commands or won't start after a bad managed value**

Unexpectedly restricted commands, or a Claude Code installation that refuses to start, can come from a wrong value that an admin set. Earlier versions ignored such values, but that ended with 2.1.283, a breaking change reported in the 2.1.345 notes of December 10, 2026. `claude doctor` lists most of the offending values, though it may miss some. The place to check is the managed `sandbox` settings.